"Tokens: why some inputs cost more than others" belongs to Claude Academy's AI Fluency collection. It starts from the fact that Claude usage is measured in tokens, the unit behind both a usage bill and the point when a rate limit kicks in. Learners find out what a token is, how to predict how many tokens a piece of text will use, and how tokens encode meaning.